**`isDesktopExtensionEnabled`**

`isDesktopExtensionEnabled` is a key in the Claude Desktop policy, the set of settings that a device management tool installs on macOS and Windows computers. With the value `false`, desktop extensions that are already installed stop loading, and members can't install new ones. Anthropic's sample policy for Claude Enterprise organizations running Cowork (local mode) under the HIPAA configuration sets this key to the string `false`.